An editor at a crossword publisher is happy for an automated loop to improve her Claude-powered clue writer, but she has house rules about puns and wants to veto an edit before any eval money is spent on it.

Setting `approve_each_round` in eval hill-climbing gives her that veto. Hill-climbing changes the app one round at a time and re-scores it on a fixed eval. With the setting on, each round first shows her the diff and a one-line rationale, then waits for a yes before running. If she says no, the round counts as a reverted round, and her reason is recorded in that round's `change.md`. A note such as "allows homophone puns, which we avoid on Mondays" therefore stays in the history of what was tried, even though the eval never ran on that change.